**`oidc.clock_skew_seconds` (Claude apps gateway)**

`clock_skew_seconds` in `gateway.yaml` sets how much clock drift the Claude apps gateway tolerates when it validates the time claims of an OpenID Connect id_token. The default is `0`, which is strict. Raise it if "token expired / not yet valid" errors appear right after sign-in because the gateway host and the identity provider disagree about the time. The value below is only an illustration.

```yaml
oidc:
  clock_skew_seconds: 30
```